**Four Mintlify Features Compared**

Mintlify's Claude Marketplace listing names four things a company can do with the documentation platform. They differ in what sets them going and in what they produce.

| Feature | What starts it | What results |
|---|---|---|
| Automatic docs updates | A change in the code or its context | A drafted update in a pull request |
| Docs drafting | A user's description of what is needed | New or edited pages in a pull request |
| Assistant answers | A reader's question about the docs | An answer with links to the pages behind it |
| Docs in Claude | A user searching from Claude | The docs searched while the user works |

The first two features are the work of Mintlify's agent, and both end in a pull request, meaning a proposed change opened for review. Their triggers differ. For automatic updates, the always-on agent is connected to the customer's code and the surrounding context, and it drafts an update when something changes. For docs drafting, a person describes what they need, and the agent writes or edits pages in the team's style.

The other two features serve people who consult the docs. Readers put questions to the Mintlify Assistant, whose answers link to the pages they rest on. Users who are working in Claude have a different route: every Mintlify site comes with an MCP server, which is what lets them search the company's docs from Claude.